**An unexplained 354 tokens**

After giving Claude Sonnet 5 a single tide-lookup function, the developer of a kayak-rental app finds several hundred input tokens that match neither her messages nor the function's definition.

The Claude API is adding them. When a request provides at least one tool in `tools`, the API automatically includes a special system prompt that enables tool use. Its tokens are billed on top of the tool definitions and the normal input and output tokens.

Two things set its size: the model, and whether `tool_choice` is `auto`/`none` or `any`/`tool`. On Claude Sonnet 5, that is 354 tokens for `auto` or `none` and 474 tokens for `any` or `tool`.

Setting `none` while still sending the tide tool keeps the 354 tokens. For small talk that needs no lookup, a request with no `tools` and a tool choice of `none` adds 0 such tokens.